# Worked Example: An Ed25519 DNS Record for the MCP Registry on a Mac

Priya owns `example.com` and wants to publish her MCP server to the official MCP Registry (in preview) under that domain. Domain-based authentication requires the name in `server.json` to have the form `com.example.*/*`, where `com.example` is her domain in reverse-DNS order; `io.modelcontextprotocol/everything` is a name of this kind. She chooses DNS authentication, which relies on a TXT record generated from a public/private key pair.

On her Apple Silicon Mac she runs this in the server project directory:

```bash
openssl genpkey -algorithm Ed25519 -out key.pem
```

It fails with `Algorithm Ed25519 not found`. The system `openssl` on macOS is LibreSSL, which does not implement Ed25519 in `genpkey`; this path needs OpenSSL 3.0 or later. She installs OpenSSL 3 and calls it by its full path:

```bash
brew install openssl@3

MY_DOMAIN="example.com"
OPENSSL="/opt/homebrew/opt/openssl@3/bin/openssl"

"$OPENSSL" genpkey -algorithm Ed25519 -out key.pem
PUBLIC_KEY="$("$OPENSSL" pkey -in key.pem -pubout -outform DER | tail -c 32 | base64)"
echo "${MY_DOMAIN}. IN TXT \"v=MCPv1; k=ed25519; p=${PUBLIC_KEY}\""
```

An Intel Mac would use `/usr/local/opt/openssl@3/bin/openssl`. She could also have skipped the install by choosing ECDSA P-384, which works on LibreSSL and produces a `k=ecdsap384` record.

In her DNS provider's control panel she adds the printed record at the apex, meaning `example.com` itself. She avoids selectors like `_mcp-auth.example.com` and `_mcp-registry.example.com`: the registry follows SPF-style rather than DKIM-style placement, would not see a record there, and would reject the login with a generic signature error. Propagation may take several minutes, after which she can log in with `mcp-publisher login dns`.